An engineer at a freight company maintains a tool that summarizes shipment exceptions. She wants to switch it to Claude Opus 5.6 and assumes the company's existing agreement, under which Anthropic keeps no prompts or outputs, extends to the new model automatically.

That agreement is legacy zero data retention (Legacy ZDR), and holding it is not enough. Claude Opus 5.6 is a Covered Model, and only some Legacy ZDR organizations are eligible to use it under that arrangement. The path to eligibility depends on the first case that describes the company: it runs a platform for its own customers, uses a cloud provider, has an Anthropic account team, or has none.

Two kinds of traffic are outside these eligibility rules: requests that use Enterprise Frontier Safeguards (EFS, whose EFS ZDR arrangement is in beta) and apps that use App Attest. She should first check whether either describes her tool.